**Is there a working example of Claude computer use?**

*New to this. Is there a complete project I can look at before building my own setup where Claude controls a desktop?*

Anthropic publishes a reference implementation of computer use, the tool that gives Claude screenshot, mouse, and keyboard control of a desktop environment. It is a complete implementation based on Docker. Look in the `computer-use-demo` directory of the `anthropics/claude-quickstarts` repository on GitHub:

```
https://github.com/anthropics/claude-quickstarts/tree/main/computer-use-demo
```

Computer use is a client-side tool, so your application runs Claude's actions in an environment you control. The Docker-based demo gives you a full implementation to get started with.